A warehouse inventory bot looks up items by product code, and the tool's JSON Schema restricts that code with a `pattern`. During review, the developer spots a typo in one of the sample inputs she attached to the tool. The request had gone through without complaint, although she expected bad samples to be rejected.

Those samples live in `input_examples`, the optional array of example inputs on a Claude API tool definition. Each one must be valid against the tool's `input_schema`, and an invalid one usually produces a 400 error. The check is not guaranteed, though. In some cases, a schema with a `pattern` being one, the API skips it and Claude sees the faulty example. A successful response therefore doesn't prove the samples are correct. She should validate every example against `input_schema` herself before sending the request.